# Decision guide: choosing an identity filter for Claude API cost reports

The beta endpoint `GET /v1/organizations/analytics/cost` (Get Cost By Dimension) in the Claude API distinguishes two things: the identity that usage is *attributed to*, called the actor, and the API key that *authenticated* the request. Three filters cover these questions, and each accepts up to 100 items.

**What did a particular user or service account spend?** Use `actor_ids[]` with tagged IDs: `user_...` for a user or `svac_...` for a service account. Add `group_by[]=actor` for a row per identity.

**What did a particular key cost in total?** Use `api_key_ids[]` with `apikey_...` IDs. It matches everything the key authenticated, whichever identity the usage is attributed to. `actor_ids[]` also accepts an `apikey_...` ID, but there it matches only usage attributed to the key itself and skips usage on that key attributed to a user or service account.

**What was spent with no key at all?** Include an empty entry, `api_key_ids[]=`, which also matches usage that no API key authenticated. Under `group_by[]=api_key_id`, such usage appears with a null `api_key_id`.

**What did a whole class of identity spend?** Use `actor_types[]`, whose values are `api_actor`, `federated_actor`, `service_account_actor` and `user_actor`, and pair it with `group_by[]=actor_type` for per-kind values.

**What did federated identities spend?** They have no tagged ID, so `actor_ids[]` cannot name them. Select them by type:

```
GET /v1/organizations/analytics/cost?starting_at=2026-03-01T00:00:00Z&actor_types[]=federated_actor&group_by[]=model
```